**Fields of a `verified_domains` entry**

Each object in the `value` array of the `verified_domains` setting, returned by the Compliance API at GET `/v1/compliance/organizations/{organization_id}/settings`, has four fields. `domain` is the verified domain name, and `idp_connection_ids` lists the identity provider (IdP) connections it routes single sign-on to. `sso_claude_ai_enforced` reports whether single sign-on is required to sign in to Claude.ai with an email address on that domain, and `sso_console_enforced` reports the same for the Claude Console. The setting reaches only API keys not restricted to a single organization.

```json
{
  "domain": "example.com",
  "idp_connection_ids": ["id"],
  "sso_claude_ai_enforced": true,
  "sso_console_enforced": false
}
```